Yesterday Ingrid, a wedding planner, used her phone to talk through flower options with a French-speaking grower. Today she wants to reread the quantities they discussed, send the record to her assistant, and type a follow-up question beneath it.

Claude keeps a record of each live translation, the beta feature that translates an in-person conversation on a shared phone. Once it ends, the conversation appears in Ingrid's chats, named for the two languages, such as "English and French." She can read it, share it with her assistant, rename it to something like the grower's name, or delete it. She can't send new messages in it, so her follow-up question has to go elsewhere.

Live translation is available on Pro, Max, and Ultra plans, in Claude for iOS (iPhone only) and Claude for Android.